Greenhouse growers chat with a farm-management assistant that has 24 tools: irrigation controls, pest logs, harvest forecasts, supplier orders and more. A typical question touches one or two of them, yet the Claude API request carries all 24 schemas every time. The developer has begun hand-writing keyword rules to guess which tools to send.

Tool search on Claude Platform is built for this case. It cuts down the tool definitions that are loaded into Claude's context upfront, and it fits agents with many tools, meaning 10 or more, where most aren't needed on every turn. The greenhouse assistant meets both conditions.

In place of the keyword rules, the developer sets `defer_loading: true` on the tool definitions and adds a tool search tool. Claude then discovers tools on demand, at the price of one extra turn for the lookup.